# Keeping installed plugins when a Claude Desktop marketplace moves

Installed plugins can survive a plugin marketplace's move to a new location, a behavior that Claude Desktop v3.6556.1 (2026-10-22) introduced. It covers all but the plugins that the marketplace pulls from another repository, which get uninstalled as before. The administrator has to carry the old marketplace's name over to the new entry, in the very change that makes the move. That name goes in `expectedName` on the new `allowedPluginMarketplaces` entry.